Asking a Zoom user for consent and trading the resulting authorization code for tokens happen at separate URLs. Consent goes through `https://zoom.us/oauth/authorize`, to which the app redirects the user. Token exchange goes through `https://zoom.us/oauth/token`, to which the app sends a POST request. The zoom-oauth skill, part of the partner-built Zoom plugin in anthropics/knowledge-work-plugins, points out this difference for User Authorization, Zoom's authorization code flow.